**How Claude's enterprise search is delivered**

Enterprise search in Claude, announced by Anthropic on October 16, 2025, comes as a dedicated, shared project personalized with the company's name. The project includes custom prompts that help Claude search effectively across the company's tools, along with simple setup steps for connecting essential work apps. After an admin sets up the project and connects those tools, everyone in the organization gets access to it automatically.